`claude-lock.json` links each file in an `ant apply` project (`ant` CLI 1.30.0 or later) to the ID of the Claude API resource it created. Its `origin` block also stores the organization and workspace holding those resources:

```json
"origin": {
  "base_url": "https://api.anthropic.com",
  "organization_id": "1b0c2a4d-6c1f-4f0e-9a57-2e8d1c3b4a5f",
  "workspace_id": "wrkspc_01JwQvzr7rXLA5AGx3HKfFUJ"
}
```

Commit this lockfile so that later runs, local or in CI, update the existing resources instead of creating them again. The first run writes it to the current directory, so run the command from the repository root.